A ticketing company expects a surge of buyers for a concert sale, and the engineer responsible for checkout hasn't yet written the code that talks to the new payment provider. He wants to know what might go wrong before he starts.

Anthropic's article "How to integrate APIs seamlessly" (October 27, 2025) recommends putting that question to Claude.ai, the web interface for Claude, before writing integration code. The advice is to ask which scenarios trigger timeouts, rate limiting or authentication failures. Its example prompt reads: "What could break with this payment API during high traffic? Include rate limiting and timeout scenarios."

The article says Claude outlines common culprits such as token expiration windows, connection pooling limits and idempotency requirements (making a repeated request safe). The stated benefit is a focused set of issues to prevent instead of discovering them through production failures.